A structural-engineering calculator uses Claude Opus 4.6 to reason through multi-step load problems. Its lead developer wants stronger reasoning without a higher per-token rate, and hopes the change is a one-line edit on a Friday.

Claude Opus 4.7 (`claude-opus-4-7`) matches the first wish. When it launched on April 16, 2026, it was Anthropic's most capable model for complex reasoning and agentic coding, and it was priced at $5 / $25 USD per MTok (million tokens), the same as Claude Opus 4.6.

The one-line edit is the risky part. Claude Opus 4.7 includes an updated tokenizer, the component that splits text into tokens, and it has API breaking changes compared with Opus 4.6. The developer should read the migration guides before upgrading and adjust the calculator's requests accordingly.